**Triage queue: four Compliance API tickets and their resolutions**

These illustrative tickets all involve a 400 `invalid_request_error` from Claude Platform's Compliance API. Remote sessions run in the cloud, and local sessions run on users' machines.

**Ticket 1: "The API says my project ID is wrong."** The call was `GET /v1/compliance/apps/sessions/remote`, and the message was `project_ids[] does not take this kind of project yet.` The ID belongs to a classic project, and the filter takes only projects in the new projects experience. An invalid value would have returned `project_ids[] holds a value that is not a valid project id.` instead.

**Ticket 2: "Is the workaround for ticket 1 a full list?"** The reporter dropped `project_ids[]` and matched each session's `claude_project_id`. That is the right fallback for classic projects and for selections with too many sessions, but it is not exhaustive, because some sessions are left out of the unfiltered list.

**Ticket 3: "Invalid file ID, and the endpoint is correct."** The error means that the path ID has a form the endpoint does not accept. With the endpoint confirmed, the ID was truncated or altered. The reporter should copy it again from the response that returned it.

**Ticket 4: "How should we detect oversized local transcript pages?"** The proposed handler searched the message text, which might be reworded. It should compare `error.details.error_code` with `transcript_page_read_limit_exceeded`, since the error type is shared with other 400s. Only the local session messages endpoint returns this error. If an oldest-first read hits it, keep the pages already read, mark the session incomplete, finish the export, and give the `request-id` response header to the Anthropic representative.